**I keep retyping the same background about my job and how I like things formatted. Can Claude Cowork just remember that?**

Use global instructions. These are standing instructions that apply to every Claude Cowork session, and they suit things like your preferred tone, your output format, or background on your role and team. To set them, open the Claude desktop app and go to Settings > Claude Cowork. Click "Edit" next to Global instructions, type what you want Claude to follow, and save.